**Is there one function that wraps the whole scArches mapping process, and what do I pass to it?**

The scArches guide in the scvi-tools skill of Anthropic's bio-research plugin defines one, `map_query_to_reference`:

```python
def map_query_to_reference(
    adata_query,
    reference_model_path,
    model_type="scanvi",
    max_epochs=100,
    confidence_threshold=0.5
):
```

`adata_query` is an AnnData of your new cells with raw counts, and `reference_model_path` points to the saved reference model. `model_type` accepts "scvi" or "scanvi", defaulting to "scanvi". `max_epochs` sets the fine-tuning epochs (default 100), and `confidence_threshold` is the minimum prediction confidence for scANVI (default 0.5). Two values come back, the mapped AnnData and the query model:

```python
adata_mapped, model = map_query_to_reference(
    adata_query,
    "reference_scanvi_model/",
    model_type="scanvi"
)
```